**Q: I'm new to the binder-gauntlet skill in Anthropic's life-sciences GitHub repo. Does it give Claude any set wording for the caveats in its results?**

It does. Binder-gauntlet, a skill for designing and checking de novo miniprotein binders, includes the reference file `binder-gauntlet/references/honest-limits.md`. Its heading reads "Honest-limits language (use verbatim or close to it)", so Claude is told to reproduce these caveats word for word, or nearly so, in the design dossier. The statements fall into three groups. The binding evidence group covers what structure predictions and controls can show. The developability group covers properties such as solubility, pharmacokinetics and immunogenicity. The scope group points readers to the dossier's list of what was not checked.